Mei's reporting script always asks for an alphabetical sort of connected tools. It ran fine until she added a breakdown by product, and now the Claude API answers with 400.

The conflict is a rule of the beta Get Connector Usage endpoint. Sending `order_by=connector_name`, or sending `order` without `order_by`, returns 400 if the request also has `group_by[]` or a filter on `product`, `rbac_group_id` or `user_id`. This request fails:

```
GET /v1/organizations/analytics/connectors?date=2026-06-08&group_by[]=product&order_by=connector_name
```

She can remove both sort parameters, or sort by a metric instead:

```
GET /v1/organizations/analytics/connectors?date=2026-06-08&group_by[]=product&order_by=distinct_user_count
```

A filter on `connector_name` alone is not among the triggers. As with every call to this endpoint, her organization must be on a Claude Enterprise plan and the key must have the `read:analytics` scope.